`"content_block_start"` and `"content_block_delta"` are values of `event.type` that Python code checks when it handles a Claude API stream event by event. A streamed response may contain text, thinking blocks or tool use, so a handler written with the Anthropic Python SDK runs `for event in stream:` inside a `client.messages.stream(...)` block and branches on the type.

```python
with client.messages.stream(
    model="claude-opus-5-6",
    max_tokens=64000,
    messages=[{"role": "user", "content": "Analyze this problem"}]
) as stream:
    for event in stream:
        if event.type == "content_block_start":
            print(event.content_block.type)
        elif event.type == "content_block_delta":
            print(event.delta.type)
```